**Timing in the Zoom plugin's multi-format transcript example**

The multi-format transcript example in the Zoom plugin's RTMS skill times its outputs in two ways. VTT and SRT cues, the timed caption entries, use times relative to the first transcript segment: `startTimestamp` is set when that segment arrives and subtracted from later timestamps. Every cue lasts a fixed 2 seconds, since `endTime = relative + 2000`. Lines in the plain-text file instead carry an absolute ISO timestamp.

```javascript
if (startTimestamp === null) {
  startTimestamp = timestamp;
}

const relative = timestamp - startTimestamp;
const endTime = relative + 2000; // 2 second duration

const txtLine = `[${new Date(timestamp).toISOString()}] ${userName}: ${text}\n`;
```